**A new session that sits idle with no error**

Sofia, a platform engineer at a retailer, created a session with its first message attached. The call succeeded, yet nothing is happening.

In Claude Managed Agents, if an organization's beta header (`managed-agents-2026-04-01`) doesn't carry `initial_events` yet, the field is dropped at the gateway rather than rejected. Sofia can detect that by polling the status and then inspecting the event log (Python, `anthropic>=0.118.0`):

```python
import time

BETAS = ["managed-agents-2026-04-01"]
deadline = time.monotonic() + 60
while session.status == "idle" and time.monotonic() < deadline:
    time.sleep(1)
    session = client.beta.sessions.retrieve(session.id, betas=BETAS)

if session.status == "idle":
    events = client.beta.sessions.events.list(session.id, limit=1, betas=BETAS)
    if next(iter(events), None) is None:
        raise RuntimeError("No events: initial_events was dropped.")
```

An idle session with no events means the field was dropped. If the seeded message does appear in the log, the field arrived, and she can keep waiting for the session to leave `idle`.